**Which `anthropic-` headers can go on a model listing request**

When building a request to list models through the Claude API's beta List Models endpoint (`GET /v1/models`), a developer can add three optional headers with the `anthropic-` prefix. One carries a version string such as `2026-10-21`, one carries an array of `AnthropicBeta` values, and one carries a workspace ID string. Their names, in that order, are `anthropic-version`, `anthropic-beta` and `anthropic-workspace-id`.